**Q: What format does validate-plugins expect for an external plugin's URL and commit?**

Two rules, called invariants, govern this in the `validate-plugins` action from anthropics/claude-plugins-community, the CI check for Claude plugin marketplaces. Invariant I4 covers the location: `source.url` or `source.repo` must be in `owner/repo` form or match this pattern:

```
^https://[A-Za-z0-9./_-]+$
```

Invariant I5 covers the commit: every external source must have a `sha` of 40 lowercase hex characters, so an abbreviated or uppercase hash does not qualify. Plugins named in the `sha-exempt` input may omit `source.sha`, but malformed SHAs still fail. I5 is in the default `warn-invariants` list, `"I1 I3 I5 I8"`, while I4 is not.